**MCP tools**

A tool in the Model Context Protocol (MCP), specification version 2026-07-28, is something a server exposes so that a language model can invoke it. Through tools, the model interacts with external systems: it can query a database, call an API or perform a computation. Every tool has a name that identifies it uniquely, and it carries metadata describing its schema. A weather tool, for instance, might be named `get_weather` and have a schema that asks for a location.